The role descriptions document that Claude writes in Claude Academy's volunteer management example covers four positions at a tutoring nonprofit: Reading Tutors, Reading Buddies, Event Coordinators and Administrative Volunteers. Every role is laid out with the same six elements: purpose, key responsibilities, time commitment, qualifications, training requirements and benefits. The descriptions are specific enough to set clear expectations while remaining welcoming to diverse applicants.